Dana, an IT lead at a logistics firm, has connected Claude Desktop to the company's LiteLLM proxy and wonders whether she must type in every model name by hand. She doesn't, provided the proxy answers `GET /v1/models`, an endpoint that is optional for gateways.

Claude Desktop on third-party (3P) can use a self-hosted LLM gateway as its inference provider. When the `inferenceModels` configuration key is left unset, the app calls the gateway's `GET /v1/models` and builds the model picker from what comes back. This is called model discovery.

The picker shows only the models whose IDs are recognizably Claude. If Dana's proxy also serves other models, or serves a Claude model under an ID that doesn't look like Claude, those entries won't appear through discovery. To choose the picker's contents herself, she sets `inferenceModels`.